At a ski resort, two Java services call Claude Opus 5.6. The trail-report writer includes a line asking Claude to reason as needed, and the rental-desk helper has no such line. A new engineer assumes the rental helper answers without reasoning and wonders how to make the trail reports more thorough.

On Claude Opus 5.6, Claude Sonnet 5.6 and Claude Opus 5.5, thinking is always on. A Claude API request that omits `.thinking(...)` is equivalent to one that sends `ThinkingConfigAdaptive`, the mode in which Claude decides when and how much to think. Both services therefore run in the same mode.

Thinking depth on these models is controlled by effort, which the Java SDK places in `OutputConfig`:

```java
MessageCreateParams params = MessageCreateParams.builder()
    .model("claude-opus-5-6")
    .maxTokens(16000L)
    .outputConfig(OutputConfig.builder()
        .effort(OutputConfig.Effort.HIGH)
        .build())
    .addUserMessage("Write today's trail report from these notes.")
    .build();
```

Left unset, effort is `medium` on all three models.